"Change the certificate option" is the Claude Enterprise MCP tunnel procedure that swaps the running install for a second one configured with the new option. Its first phase adds the second install, and its second phase removes the first. One exception reorders the work. The first install is removed early when the second install needs a certificate authority (CA) that the tunnel lacks, another install uses the tunnel's second CA, and nothing except added hosts shares the first install's CA.